**Mantle `400` that names the model ID**

A `400` error from the Amazon Bedrock Mantle endpoint that names the model ID tells a Claude Code user that the model isn't served on Mantle. Mantle keeps a model lineup separate from the standard Amazon Bedrock catalog, which is why an inference profile ID such as `us.anthropic.claude-sonnet-4-6` doesn't work there. How you fix the error depends on whether Claude Code connects through a gateway, so check that first.